Omar runs the software side of a small greenhouse. His agent has one tool that reads a temperature sensor and another that sets a vent to a given position, and he wants clients to see friendly names and know how each tool behaves.

Tool annotations in the TypeScript Agent SDK, passed in the last argument of `tool()`, describe this with optional hints:

- `title` is a human-readable title and defaults to `undefined`.
- `readOnlyHint` defaults to `false`; `true` means the tool does not modify its environment.
- `idempotentHint` defaults to `false`; `true` means repeated calls with the same arguments have no additional effect. It is only meaningful when `readOnlyHint` is `false`.

The sensor tool gets `{ annotations: { title: "Read temperature", readOnlyHint: true } }`. The vent tool changes something, so it gets `{ annotations: { title: "Set vent", idempotentHint: true } }`. Clients should not base security decisions on these hints.